# Code review: reading spend figures from a Claude API spend limit increase request (Python)

**Context.** A Python script has fetched a spend limit increase request from the Claude API with `GET /v1/organizations/spend_limit_increase_requests/{spend_limit_increase_request_id}` and decoded the JSON body into a dictionary named `req`. The submitted change computes the difference between two figures:

```python
summary = req["spend_summary"]
gap = summary["amount"] - summary["period_to_date_spend"]
fallback = summary["auto_raise"]["reverts_to"]
```

**Comment 1: the operands are strings.** In the endpoint's example response, the monetary values in `spend_summary` are quoted strings and not JSON numbers: `amount` is `"50000"`, `period_to_date_spend` is `"12050.5"`, and `currency` is `"USD"`. Subtracting one Python `str` from another raises a `TypeError`. Convert both first. `int()` would reject `"12050.5"`, so `Decimal` is the better fit.

**Comment 2: `reverts_to` is an object.** The example's `auto_raise` object holds three fields: `expires_at` (a timestamp), `reverts_to` and `spend_limit_increase_request_id`. The `reverts_to` value appears as `{"amount": "50000", "type": "amount"}`, so `fallback` above receives a dictionary and not a figure.

**Comment 3: log the currency and period too.** The example `spend_summary` contains `actor`, `amount`, `auto_raise`, `currency`, `period`, `period_to_date_spend`, `scope`, `source` and `spend_limit_id`, so both labels are available next to the figures.

**Suggested revision:**

```python
from decimal import Decimal

summary = req["spend_summary"]
gap = Decimal(summary["amount"]) - Decimal(summary["period_to_date_spend"])
fallback = Decimal(summary["auto_raise"]["reverts_to"]["amount"])
print(gap, fallback, summary["currency"], summary["period"])
```

With the example's values, `gap` is `Decimal("37949.5")` and `fallback` is `Decimal("50000")`.